`cancel(...)`, reached through `client.messages().batches()` in the Claude Java SDK, needs one argument: a batch ID. The ID identifies a Message Batch, a set of Messages API requests being processed asynchronously, and `batch.id()` supplies it when the `MessageBatch` from creation is still in scope. The call hands back another `MessageBatch`, which represents the batch that is being canceled.

```java
MessageBatch canceled = client.messages().batches().cancel(batch.id());
```